**`CreateMessageResult.content` arrays and spec versions (MCP SEP-1577)**

`CreateMessageResult.content`, the content of a Model Context Protocol (MCP) sampling reply, can be an array or a single block under SEP-1577, with one restriction: `sampling/createMessage` MUST NOT return an array there before spec version Nov 2025. That rule guarantees backwards compatibility at the wire level. It does not protect application code, which may break with new SDK releases because it needs to test whether `content` is an array or one block and handle each case. SEP-1577 was created 2025-09-30 and is a Final historical record, not the current specification.